`repositories` and `read_only_repositories`, sent together in one update, move a GitHub repository between write and read-only access in a Claude Tag Bundle (Claude Tag API, beta, Claude Enterprise only). The lists can't overlap, so making a repository read-only also requires replacing any organization-wide `owner/*` entry that covers it. This Python request makes `acme/api` read-only:

```python
client = anthropic.Anthropic()

result = client.beta.organization.claude_tag.bundles.repositories.update(
    "capp_011CZkZjLP1cWxj5EtMmdgbq",
    repositories=["acme-labs/*", "acme/web"],
    read_only_repositories=["acme/api", "acme/docs"],
)
```